Before limiting how much work a website accessibility checker does per site, its developer wants to know what Claude Opus 5.6 currently generates. Counting words in the final report misses the reasoning and the tool calls.

The response object already carries the number. In the Python SDK, call the Messages API without `task_budget` and read `response.usage.output_tokens`, which covers text, thinking and tool calls:

```python
client = anthropic.Anthropic()

response = client.messages.create(
    model="claude-opus-5-6",
    max_tokens=4096,
    messages=[
        {"role": "user", "content": "Check these page templates for accessibility problems."}
    ],
)

print(response.usage.output_tokens)
```

An agentic loop makes many requests, so the developer sums this value across all of them and adds the tokens of the appended tool results. The total per site is the baseline for a task budget, the advisory token allowance for a whole loop, which is in beta on supported models and needs the `task-budgets-2026-03-13` header.